An eyewear retailer's Owner has just tried to cancel an exposed connect token on the MCP tunnel that links Claude Enterprise to the frame inventory servers. The engineer proposes a pause: let the sessions opened with the old token drain, then look at the rest.

What happens next depends only on whether the revoke went through. If it fails twice, the team leaves the leaked-token steps and responds to a compromised MCP tunnel. In any other case they continue straight to checking the tunnel's certificates and tokens.

The pause has no place in that sequence. A connect token can have open connections that have yet to end, and the check goes ahead without waiting for them. Here the revoke succeeded on the first try, so the engineer begins listing the certificate authorities (CAs) in use for the Owner to compare.